Leila, a logistics analyst, asks Claude through the Anthropic API to write and run a script that fetches her shipment spreadsheet from a web address and charts delivery delays. The script has no way to reach that address.

The reason is that the code execution tool, which lets Claude run Python code, works in an isolated Docker container with no network access. It cannot make external API calls. Because of this, the Files API is the primary way to get data into and out of the execution environment.

For the way in, Leila uploads the spreadsheet with the Files API and includes its file ID in a container upload block in her message. For the way out, she uses the Files API to download the chart that Claude generates and stores in the container.